**I can't get the Safety Cases API working for our Google Cloud EFS project. How do I reply to a case?**

That API isn't available on Claude Models on Google Cloud (Google managed). With Enterprise Frontier Safeguards (EFS, beta) on this platform, you reply by writing a file to Cloud Storage.

A Safety Case is a report of possible misuse found by automated review. Investigate it first. Then save a response file in the same bucket where the case appeared, at this path:

```
gs://YOUR_BUCKET/review-responses/CASE_ID.json
```

Replace `CASE_ID` with the value of the Safety Case's `id`. You have 7 calendar days, which includes weekends. If no response arrives in that time, Anthropic may take action.